**`disableEssentialTelemetry` in Claude Desktop on 3P**

`disableEssentialTelemetry` ("Block essential telemetry") is a boolean managed-configuration key for Claude Desktop on 3P (third-party deployments). It defaults to `false` and has been available since version 1.2581.0. Turning it on blocks the crash, error and performance reports that go to Anthropic. It also stops the app's product-usage analytics and Claude Code's error reports. With the key on, the app only logs crashes.